A paraplanner preparing a review knows the firm serves two families with the same surname and worries that data from the wrong one could slip into the briefing. In the `/pre-meeting` skill of Anthropic's Claude for Financial Advisors plugin, the main Claude stays responsible for client identity even though subagents do the reading. A `source-extract` subagent never resolves identity: if it finds several candidates or a mismatch, it returns `IDENTITY MISMATCH` with what it saw and stops.

The skill then has Claude show the advisor the candidates, confirm, and re-dispatch. Before assembling anything, Claude verifies that all returned blocks agree on the household. A mismatch on accounts the advisor already confirmed isn't asked about again; Claude re-dispatches with the confirmed set and says the titles need not match.